**Q: My plan is to save the BigQuery connector in Claude Tag now and switch it on for the analytics channel afterwards. It starts off disabled, right?**

It doesn't start disabled. In Claude Tag, the first credential you add for a service such as BigQuery from the **Claude's connectors** tab is on in every workspace and every channel the moment you save it. If this is your first BigQuery credential, clicking **Connect** makes it available everywhere, not only in the analytics channel. An admin who wants narrower reach needs to look into where the new connector applies before saving it rather than after.